**Q: My rule has always been fewer prompts, fewer things to go wrong. We run a multi-step Claude workflow at large scale, so shouldn't I merge the steps into one prompt to keep results uniform?**

For consistency, the recommendation points the other way. When prompts are chained so that each prompt to Claude handles only one subtask, inconsistency errors go down across scaled workflows. Chaining here means splitting a complex task into smaller, consistent pieces and writing a separate prompt for each piece.

Suppose your workflow classifies a support ticket, picks out its key issues and proposes action items. A chained version uses three prompts, one per step. If inconsistent output across many runs is the problem you are trying to solve, keep the steps separate and limit each prompt to its own subtask.